A trivia-game host shows Claude's reasoning with a typewriter effect. Two glitches appear: a whole paragraph sometimes lands at once, and the panel occasionally hides itself although text follows. The code hides the panel on the first fragment that has no characters.

Both come from normal Claude API streaming. Thinking text, delivered in `thinking_delta` events, can arrive in large chunks between smaller ones, because the stream processes content in batches. An empty `thinking_delta` can also appear in a block that carries text, so one empty event says nothing about the whole block:

```sse
data: {"type":"content_block_delta","index":0,"delta":{"type":"thinking_delta","thinking":""}}
```

The game can buffer incoming text and release it at its own pace to smooth the animation. It should judge whether a block is empty only after `content_block_stop`, from the accumulated text.